Returning a tool's output to Claude takes no special message role. You place it in a message like this one:

```json
{
  "role": "user",
  "content": [
    {
      "type": "tool_result",
      "tool_use_id": "toolu_01A09q90qw90lq917835lq9",
      "content": "15 degrees"
    }
  ]
}
```

Where some APIs split tool use off or label it with a `tool` or `function` role, the Claude API builds it into the `user` and `assistant` message structure, so calls and results are blocks within those two message types.